When its first-choice model errors out, a coding-interview practice site retries on a different Claude model mid-session. To keep the retry light, the developer forwards only the last few exchanges. Claude Haiku 5.5 is about to join the rotation.

Any router or fallback that moves a conversation between models should keep sending the conversation's whole history. For this site's Messages API code, that means passing the complete `messages` list to whichever model takes over, rather than a trimmed tail.

Some model switches drop the conversation's reasoning, and the full history is what should travel across them. The developer should therefore check each switch the fallback can make, into Claude Haiku 5.5 and out of it, as part of the migration. The advice applies whichever earlier Haiku model the code is migrating from.